**Q: When I register my MuData object with MultiVI, I believe I can drop the batch argument. Is it really optional?**

It is. The MultiVI reference in the scvi-tools skill of Anthropic's bio-research plugin marks `batch_key` as optional in its setup call, `scvi.model.MULTIVI.setup_mudata`. That call registers the combined RNA and ATAC object, `mdata`, before the model is created. Both `rna_layer` and `atac_layer` are set to `"counts"`. The `modalities` dictionary maps `"rna_layer"` and `"batch_key"` to the `"rna"` modality and maps `"atac_layer"` to the `"atac"` modality.

```python
scvi.model.MULTIVI.setup_mudata(
    mdata,
    rna_layer="counts",
    atac_layer="counts",
    batch_key="batch",  # Optional
    modalities={
        "rna_layer": "rna",
        "batch_key": "rna",
        "atac_layer": "atac"
    }
)
```